**Q: Why not just have people tag and sort the data? What does Clay say about manual accuracy?**

Yash Tekriwal, Head of Education at the sales outreach platform Clay, addressed this in Anthropic's case study on the company. He called retaining and categorizing data accurately "a major challenge" and said, "Manual processes are time-consuming and prone to human error, with accuracy rates often between 50-70% even with incentives for quality." In his view AI is better for these repetitive tasks, which lets humans focus on more complex, creative work. Tekriwal also said AI-powered tooling had been "a multiplicative force for where we're at size-wise," helping people do more, at higher quality, with the same level of resources.